The startup step of the reference custom tool loop, the restartable async Python client for Claude Managed Agents, is a read of the session's history. When the last turn recorded there is already over, the loop ends immediately. This check dictates the calling order: application code sends the `user.message` for the new turn beforehand and starts the loop afterward. Launched too early, the loop can find only a completed turn and exit.